**Flashcards: availability and setup of Claude's effort parameter**

**Front:** What is effort?
**Back:** A Claude Platform parameter that controls how many tokens Claude uses when responding.

**Front:** Name the platforms where effort is stable.
**Back:** Seven: the Claude API, Amazon Bedrock, Amazon Bedrock (bedrock-runtime), Claude Platform on AWS, Claude Models on Google Cloud (Anthropic managed), Claude Models on Google Cloud (Google managed) and Microsoft Foundry.

**Front:** Is effort eligible for zero data retention (ZDR)?
**Back:** Yes, with one caveat: restrictions apply to Covered Models.

**Front:** Which Claude 4 model IDs accept effort?
**Back:** `claude-opus-4-8`, `claude-opus-4-7`, `claude-opus-4-6`, `claude-sonnet-4-6` and `claude-opus-4-5-20251101`.

**Front:** Which other model IDs accept it?
**Back:** `claude-mythos-preview`; `claude-fable-5`, `claude-fable-5-1`, `claude-fable-5-2`; `claude-mythos-5`, `claude-mythos-5-1`, `claude-mythos-5-2`; `claude-opus-5`, `claude-opus-5-5`, `claude-opus-5-6`; `claude-sonnet-5`, `claude-sonnet-5-5`, `claude-sonnet-5-6`; and `claude-haiku-5-5`.

**Front:** Where does `effort` go in Managed Agents?
**Back:** On the agent's model object, or in a session's model override.

**Front:** A Managed Agents agent has no `effort` value. Does it run at the Messages API default?
**Back:** Not necessarily. A default level applies, and for some models it differs from the Messages API default.

**Front:** Must thinking be active for effort to have an effect?
**Back:** No. Effort applies to every output token, so it works with thinking or without it. When thinking is active, those tokens are affected as well.

**Front:** A model offers adaptive thinking. Which control is recommended for thinking depth?
**Back:** Effort.